An indie game studio calls the Claude API directly and wants a level-testing agent that changes course when a test run reveals something unexpected. The lead needs to know which models can reason between tool calls, a feature named interleaved thinking.

On the Claude API, these models have it available in both the Messages API and Managed Agents:

- Claude Fable 5.2, 5.1 and 5
- Claude Mythos 5.2, 5.1 and 5, plus Claude Mythos Preview
- Claude Opus 5.6, 5.5, 5, 4.8, 4.7 and 4.6
- Claude Sonnet 5.6, 5.5, 5 and 4.6
- Claude Haiku 5.5

Claude Opus 4.5 and Claude Haiku 4.5 are the beta cases. They interleave through the Messages API only, with the deprecated extended thinking and the `interleaved-thinking-2025-05-14` header. If the studio picks Managed Agents, it chooses from the five groups above.